A paralegal at a manufacturing company is asked to sanity-check what a dismissed worker could claim for overtime. The worker earned commissions and extra pay for night shifts, and she is unsure whether those count.

The termination-review skill in the employment-legal plugin (Anthropic's anthropics/claude-for-legal repository) sends back-pay calculations to `wage-hour-qa` Step 2a. It describes that step's regular-rate scaffold as follows:

- §207(e) inclusions go into the regular rate: non-discretionary bonuses, commissions and shift differentials.
- The premium is 0.5× when straight time was already paid for the overtime hours, and 1.5× otherwise.
- Liquidated damages are added under §216(b).
- The statute of limitations under §255(a) is 2 years, or 3 years if willful.

Under the scaffold, the commissions and night-shift pay are included. The resulting number carries `[verify — consult wage-and-hour counsel before asserting or paying]`.